**Which beta flag goes with which compaction trigger**

A long Claude API conversation can have its older messages summarized in two ways, and each way has its own beta. If you want the summary written automatically once the prompt reaches a set number of input tokens, the request needs `compact-2026-01-12`. If you would rather ask for the summary yourself, in a request sent whenever you choose, the flag is `compact-2026-09-04`. With the Anthropic Python SDK:

```python
threshold_betas = ["compact-2026-01-12"]  # token-threshold trigger
on_demand_betas = ["compact-2026-09-04"]  # summary requested separately
```